**Q: A colleague told me the Pega Blueprint listing on claude.com gives a specific figure for how much time teams save. What's the number?**

There is no number there; your colleague is mistaken on that point. The Pega Blueprint listing in the Claude marketplace makes a qualitative claim about speed. It says teams use Blueprint, an AI-powered application design tool, to move from initial concept to a working application "far faster than traditional design approaches allow." The comparison is with traditional design approaches, and the span in question runs from the first concept to a working application. That statement is the listing's claim, and it comes without a percentage or a time figure.